Priya is the only backend engineer on call for a small booking app, and checkout has started failing in production. She has Claude open beside her editor, but it can only see the code she pastes in, and she wants it to look at what is actually going wrong on the live system.

The Claude marketplace lists a plugin for this called Honeybadger. Its listing describes it as a way to "Investigate production errors, query logs, and manage dashboards and alarms from your AI assistant." According to that listing, the plugin is Honeybadger's official MCP server, and its purpose is to supply an AI assistant with the production context that it needs to debug issues. To set it up, Priya would open the Honeybadger page in the Claude marketplace and select the "Add to Claude" button, which opens in a new tab.